**Citations are enabled on all my `search_result` blocks, yet my extraction responses have almost none. The prompt says "respond with JSON only." Bug?**

The JSON-only request is the likely cause. On the Claude API, `search_result` blocks let Claude cite your own documents, and with citations enabled they normally appear automatically on the response text blocks that use your content. When the prompt asks for nothing but JSON, however, the response might contain few or no citations. Setting `"citations": {"enabled": true}` therefore doesn't guarantee citations under that kind of prompt. For extracting structured data with a citation for each value, Anthropic's documentation has a dedicated topic titled "Get structured data with citations."